**Inline agents and `BetaManagedAgentsMultiagentInlineAgents`**

`BetaManagedAgentsMultiagentInlineAgents` is the setting in the beta Claude Managed Agents API that controls whether an agent can define inline agents. An inline agent is one that the agent defines itself, either in a workflow run's plan or when it spawns a session thread. The inline agent is not saved. The setting comes in an enabled variant and a disabled variant.

```
BetaManagedAgentsMultiagentInlineAgents =
  BetaManagedAgentsMultiagentInlineAgentsEnabled
  or BetaManagedAgentsMultiagentInlineAgentsDisabled
```